An analyst reviewing Security posture events may want to read the comment left with an attestation, or to learn whether the control is manual, automatic, or information-only. Neither detail is available from the Activity Feed in Anthropic's Compliance API, which does not even indicate that a comment was saved. When someone rewrites a comment, the new save that this takes appears in the feed like every other save that keeps the attestation's value.